**Code you don't need to write, and the decision you still make**

Teams that bring Model Context Protocol (MCP) servers to Claude Managed Agents (beta) can skip three helpers, each within stated limits.

**A URL cleaner.** A session's MCP credentials come from a vault, a registered collection of credentials. The platform chooses one by comparing its `mcp_server_url` with the `url` in the agent's `mcp_servers` entry. Both are normalized first: the scheme and host become lowercase, and any default port or trailing slash is removed. Host casing, a default port and a trailing slash are therefore harmless. The limit is that another path, another subdomain or a non-default port blocks the match. On Amazon Bedrock, AgentCore Gateways replace server URLs.

**An overflow handler.** MCP tool output above 100,000 characters, or about 25,000 tokens, is diverted to a sandbox file with no configuration. In place of the full text, the model gets a truncated preview and the path where it can read the rest.

**A reconnect call.** When a server is unreachable or turns down the credential, the session starts anyway and remains interactive. The platform tries the connection again at the next change from `session.status_idle` to `session.status_running`.

**What remains yours.** The failure is announced in a `session.error` event, and your application sets the policy. It can stop further interaction, kick off a credential rotation, or let the agent proceed without the tools from that server. An agent whose whole job depends on that server is a candidate for the first option, while one that uses it as an extra suits the third.